A school administrator's grid of per-campus attendance charts ends with blank boxes in the last row and lacks an overall heading. The small-multiples code (one panel per category) in the data-visualization skill of Anthropic's Data Analyst plugin handles these details. It flattens the axes when there is more than one category and wraps the single axis in a list otherwise, so one loop serves both cases. The modulo lets colors cycle when categories outnumber the palette. Here `categories` holds the unique categories, `n_cats` is their count, and `fig` and `axes` come from `plt.subplots`.

```python
PALETTE_CATEGORICAL = ['#4C72B0', '#DD8452', '#55A868', '#C44E52', '#8172B3', '#937860']
axes = axes.flatten() if n_cats > 1 else [axes]

for i, cat in enumerate(categories):
    ax = axes[i]
    subset = df[df['category'] == cat]
    ax.plot(subset['date'], subset['value'], color=PALETTE_CATEGORICAL[i % len(PALETTE_CATEGORICAL)])

for j in range(i+1, len(axes)):
    axes[j].set_visible(False)

fig.suptitle('Trends by Category', fontsize=14, fontweight='bold', y=1.02)
```

The second loop hides leftover empty subplots, and `fig.suptitle` adds the overall title.